Usage analytics are not currently available through the Skills API (`/v1/skills`), the part of the Claude API used to upload Agent Skills and manage their versions. An Agent Skill is a directory with a `SKILL.md` file and any bundled resources. A team that needs a record of which Skills are included in its requests should implement logging in its own application, since that API does not currently supply the figures.